**Duplicate or unrecognized answers to an MCP task**

A Model Context Protocol client might send an answer to a question the server never asked, or answer the same question twice. Under the Tasks extension, the server ignores both cases: it takes only `inputResponses` whose keys match `inputRequests` that are still outstanding. Its acknowledgment to the client is an empty result. These rules govern how a server handles the `tasks/update` request.